Manoj Desai is identified in Anthropic's Rakuten case study as Manager at Rakuten's AI Empowerment Section. Speaking about Anthropic's AI coding tool and its place at the Japanese technology company, he said, "Claude Code is not just a tool—it's part of our AI journey." The remark appears in the case study's discussion of Rakuten's plans to scale Claude Code access across its developer organization after successful pilots.